# Worked example: activity for two RBAC groups

An administrator of a Claude Enterprise organization wants September 2026 activity for the Design and Research groups together. The Claude API's beta Get Activity Summaries endpoint can scope its daily series to RBAC groups. The administrator uses a key with the `read:analytics` scope and keeps the two group ids in shell variables.

```bash
curl -G https://api.anthropic.com/v1/organizations/analytics/summaries \
    -H "Authorization: Bearer $ANTHROPIC_API_KEY" \
    -d 'starting_date=2026-09-01' \
    -d 'ending_date=2026-10-01' \
    -d "filter[]=rbac_group_id:$DESIGN_GROUP_ID" \
    -d "filter[]=rbac_group_id:$RESEARCH_GROUP_ID"
```

**The filter.** Each `filter[]` value has the form `dimension:value`, and `rbac_group_id` is the only dimension supported. Sending the parameter twice combines the groups with OR, so members of either group match. A request can hold up to 100 entries.

**The ids.** Either variable may contain a tagged id beginning with `rbac_group_`, the form that appears in responses and in the spend-limits API, or a bare group UUID.

**Who matches.** The endpoint uses time-of-usage attribution, which means that a user matches on a UTC day if they held the group at any point during that day. Suppose a user outside both groups joins Research late on 2026-09-10 UTC. That user matches on 2026-09-10 and does not match on 2026-09-09.

**The rows.** All 30 daily entries are scoped to the matching members and re-aggregated from member-level activity. The org-wide seat and invite fields are null on these rows, and the adoption rates derived from them are null as well. The administrator reports active user counts from this response and leaves adoption rates out.